A `404` error with the message `could not determine the organization and workspace` looks like a failure, but it is normal when you create an agent on a self-hosted Claude Managed Agents server. The warning appears first, and agent creation follows it. It comes from the `ant` CLI's `ant apply` command, as in `ant apply --yes quickstart-agent.md`, when the CLI points at your own server.